# Worked example: one callback for several tool events (Python Agent SDK)

The goal is to log file-changing tool calls in a `claude-agent-sdk` application: a line before the tool executes, a line after it succeeds, and a line if it fails. Those moments are the `PreToolUse`, `PostToolUse` and `PostToolUseFailure` hook events. A fourth tool-related event, `PermissionRequest`, is called when a permission decision is needed, and this example does not use it.

**Step 1: match the signature.** Every hook callback has this type:

```python
HookCallback = Callable[[HookInput, str | None, HookContext], Awaitable[HookJSONOutput]]
```

The arguments are `input`, the typed hook input; `tool_use_id`, an optional identifier for tool-related hooks; and `context`. The result is an awaitable `HookJSONOutput`, which an `async def` function provides.

**Step 2: branch on the event.** `HookInput` is a discriminated union, meaning one field, `hook_event_name`, determines which member arrived.

```python
async def log_tool(input, tool_use_id, context):
    event = input["hook_event_name"]
    if event == "PreToolUse":
        print("about to run", input["tool_name"], tool_use_id)
    elif event == "PostToolUse":
        print("succeeded", input["tool_name"], tool_use_id)
    elif event == "PostToolUseFailure":
        print("failed", tool_use_id)
    ...  # build and return a HookJSONOutput here
```

In the first branch the input is a `PreToolUseHookInput`, and in the second a `PostToolUseHookInput`. The function ignores `context`, a `HookContext` whose only field, `signal`, is marked for future abort signal support.

**Step 3: select the tools.** `HookMatcher` pairs a tool name or pattern with a list of callbacks:

```python
file_logging = HookMatcher(matcher="Write|Edit", hooks=[log_tool])
```

Using `"Bash"` as the `matcher` value would target that tool instead. Left unset, `matcher` is `None` and `hooks` is an empty list.